"No API spans" is the OpenTelemetry problem in which nothing from the Claude API reaches your observability platform, and it comes with three checks. First, confirm that the workspace is covered by an enabled destination, the setting that names your OTLP endpoint and its authentication. Second, consider timing: once a destination starts covering a workspace, its spans can take up to a minute to arrive. Third, inspect the request's `traceparent` header, since the API emits no span when the sampled flag there is off.